Partner-operated platforms have their own transparency controls, and those are the ones to consult when you use Claude through Amazon Bedrock or Claude Models on Google Cloud (Google managed). Content from these two platforms does not generate `anthropic_access` events, the Compliance API records of human views by Anthropic personnel. Such events do not come from Microsoft Foundry either, where the feature is not available. That feature, which produces the events on covered surfaces such as the Claude API, is Access Transparency.